# One check for both edited and newly written TypeScript files

Marek maintains a TypeScript library. His Claude Code lint hook, a shell command run after tool calls, catches Claude's changes made with the `Edit` tool but misses files produced with the `Write` tool. His handler has `"if": "Edit(*.ts)"`, which names only one tool.

The `if` field filters a handler by tool name and arguments. Covering several tools takes separate handlers, each carrying its own `if` value. Pipe alternation such as `Edit|Write` is supported one level up, in the `matcher`. Marek uses the matcher for both tools and adds one handler per tool:

```json
{
  "hooks": {
    "PostToolUse": [
      {
        "matcher": "Edit|Write",
        "hooks": [
          { "type": "command", "if": "Edit(*.ts)", "command": "\"$CLAUDE_PROJECT_DIR\"/.claude/hooks/lint-ts.sh" },
          { "type": "command", "if": "Write(*.ts)", "command": "\"$CLAUDE_PROJECT_DIR\"/.claude/hooks/lint-ts.sh" }
        ]
      }
    ]
  }
}
```

If he didn't care about the file extension, the `Edit|Write` matcher alone would be enough.